**Q: How does a command running in Claude Code's bash sandbox get to the internet, and how much control do I have over that traffic?**

In the sandboxed bash tool that Anthropic announced on October 8, 2025, internet access is allowed only through a unix domain socket connected to a proxy server, and that proxy runs outside the sandbox. This is the tool's network isolation. The proxy restricts the domains that a process can connect to, and it handles user confirmation when a new domain is requested. You can choose to allow or disallow specific domains. For further-increased security, Anthropic also supports customizing the proxy to enforce arbitrary rules on outgoing traffic.